**I'm new to paid search and the ad platform dashboards intimidate me. How would I actually build a campaign with Adspirer Search Ads?**

You would do it by talking. Adspirer Search Ads, a paid search plugin on the Claude marketplace, is built around creating campaigns through conversation instead of dashboards. You state a business objective, and according to its listing the plugin turns that objective into well-structured search campaigns. The listing's example objective is "more demos under a $50 cost-per-lead," where cost-per-lead is the ad spend needed to get one lead. The listing also says Adspirer's work continues once the campaigns have launched, so the initial build is not where it stops. It works with Google Ads and Microsoft Advertising (Bing Ads).